Does your model gateway insert caching markers into the requests that it forwards? On self-hosted Claude Managed Agents, some turns can fail when it inserts too many. A gateway reached through `ANTHROPIC_BASE_URL` under the default provider has to leave the count unchanged, adding none. One reached with `inference.provider` set to `gateway` can add a single marker and no more. The markers that these limits count are `cache_control` breakpoints.